A repository-synced plugin at Farid's insurance brokerage is giving agents bad output, and the developer needs two days to repair it. Farid, Owner of the Claude Enterprise organization, wants it out of use until then, even for people who already installed it.

He sets the plugin's availability to **Not available** in Claude's **Organization settings**, through **Default access** in the plugin's row menu on the **Inventory** tab or **Plugins** page. Members stop seeing it, and Claude stops loading it, including for those who had it installed. Two further checks matter. If the plugin's folder is inside another plugin's folder, the outer plugin needs **Not available** too. On Enterprise, a group's own **Group access…** setting replaces the organization-wide one for its members, so each such group must also be set to **Not available**. Once the fix has synced, Farid sets availability back.